Carlos does IT for a guitar school whose lessons run in Zoom meetings embedded in its website. The code already asks for a sharper picture, yet teachers still see blurry fingers on the fretboard, and he wants a checklist.

The Meeting SDK web reference in the Zoom plugin for Claude lists four requirements for enabling 720p in the Zoom Meeting SDK for Web:

1. Contact Zoom Support to enable it on the account.
2. Enable "Group HD" in Zoom profile settings.
3. Have SharedArrayBuffer available. This browser feature depends on the server sending the COOP/COEP headers, `Cross-Origin-Opener-Policy: same-origin` and `Cross-Origin-Embedder-Policy: require-corp`.
4. Have a solid internet connection and low CPU usage.

Only the third item concerns the web server. Carlos contacts Zoom Support, turns on "Group HD", checks the headers, and then looks at the teachers' connections and CPU load.